Marta maintains a warehouse agent whose `delete_order` tool erases records. She has given the tool the `always_ask` permission policy, which sends its calls to her approval callback, and she left the annotations empty because she had read that tools count as destructive by default.

That assumption has an exception in the Claude Agent SDK. The annotation `destructiveHint` states that a custom tool may perform destructive updates, and its default is `true`. For `always_ask` calls, however, an unset `destructiveHint` counts as `false`. On any tool marked `always_ask`, she should therefore set it explicitly, as the fifth argument of the TypeScript `tool()` helper:

```typescript
{ annotations: { destructiveHint: true } }
```

This matters in `auto` or `plan` permission mode, where the auto mode classifier can otherwise approve some `always_ask` calls in place of her `canUseTool` callback. The `permission_policy` field that holds `always_ask` is TypeScript-only and requires Agent SDK v0.3.301 or later.